`client.messages.stream({...})` in the Claude TypeScript SDK returns an object that serves two purposes. It can be iterated with `for await` to handle events as they arrive, and afterwards `await stream.finalMessage()` yields the complete message. That message includes `usage.output_tokens`, the number of output tokens. One request therefore provides both live events and the whole result.

```typescript
const stream = client.messages.stream({
  model: "claude-opus-5-6",
  max_tokens: 64000,
  messages: [{ role: "user", content: "Hello" }],
});

for await (const event of stream) {
  // Process events...
}

const finalMessage = await stream.finalMessage();
console.log(`Tokens used: ${finalMessage.usage.output_tokens}`);
```